**Decision guide: can your organization use linked billing in Linear?**

Linear is listed in the Claude Marketplace as a "Product development system" that is "Powered by Claude." The listing describes it as the system in which engineering, product, and design teams plan and build software together. Linear supports linked billing, a beta feature under which Anthropic bills a customer for the Claude usage that takes place in Linear. The questions below follow the terms in the listing.

**1. Who bills your Claude Platform organization?**
If Anthropic bills it directly, you can link that organization in Linear. Direct billing by Anthropic is the stated condition for linking.

**2. Who charges for Claude usage after linking?**
Anthropic does. Once the organization is linked, Anthropic bills you for the Claude usage in Linear.

**3. Do you have an existing Anthropic commitment?**
If you have one, you can use it for that Claude usage. Paying as you go is the other option, so a commitment is not required.

**4. Are you counting on credits?**
Some credits can't be used with linked billing in Linear. A plan that depends on credits should allow for this limit.

**5. Does Linear charge you a subscription?**
Any subscription that Linear charges is billed separately. Linking covers the Claude usage and does not move the subscription onto the Anthropic bill.

An organization that is billed directly by Anthropic, links itself in Linear, and also has a Linear subscription would therefore see two sets of charges: Claude usage from Anthropic, and the subscription billed apart from it.